**Changing MCP Gateway settings in a Helm deployment**

Adjusting the log level, the permitted upstream IP ranges, or TLS settings for `https://` routes on the MCP Gateway happens in the Helm values file when MCP Tunnels runs on Kubernetes. MCP Tunnels is in private beta, and the gateway is the Anthropic-supplied piece that routes Claude's requests to private MCP servers. The relevant gateway fields are `log_level`, `upstream.allowed_ips` and `upstream.tls`. Nest them beneath `gateway.config`, and the chart carries them into the gateway's own config file, as it does for the other fields placed under `gateway.config.*`.